On Monday morning Henrik, who handles admin duties for a regional publisher, has been told to hook an outside service up to @Claude in Slack before the editorial meeting. He has never done it and needs the exact clicks.

The `config-guide` skill of the claude-tag-troubleshoot plugin uses one procedure for both connections (authenticated links to external services) and presets (one-click integration templates):

1. Open claude.ai → admin settings → **Claude in Slack**.
2. Select the identity profile that should carry the integration.
3. Open **Connections** (or **Presets**) and add the one needed.
4. Complete any provider consent flow if prompted.

The profile is chosen before anything is added because it carries the integration: an OAuth token is stored as a credential on it, and an MCP server's tools become available where it applies. Henrik then starts a fresh Slack thread, since the change takes effect on the next new session.